Kenji, a graduate student in geology, entered his number on the Claude sign-up screen two minutes ago, and his phone is still silent. He is tempted to start over.

A short wait is normal in Claude's phone verification, because the code may take a few minutes to arrive by text. The threshold to watch is five minutes. If more than five minutes pass with no message, Kenji should click "Try again," which resets the modal, the pop-up window where the number is entered. He then reenters his phone number and checks that it is the correct one. Should the code still not arrive after he reenters the number, he will need to try a different phone number to verify his Claude account.